A city's recycling helper ("which bin does this go in?") is being prototyped by volunteers in four languages, and the code reviewer wonders why half the submissions assemble an object first while the others do not. Both styles are right for their Anthropic SDK. In Java and Rust, `messages()` is a method, and the request is a `MessageCreateParams` object completed with `.build()` and then handed to `create`:

```java
var params = MessageCreateParams.builder()
    .model(Model.CLAUDE_OPUS_5_6)
    .maxTokens(1000)
    .addUserMessage("Which bin takes a pizza box?")
    .build();

Message message = client.messages().create(params);
```

Rust makes the same call, written `client.messages().create(params).await?`. The PHP and Ruby quickstarts for the Claude API have no builder step. PHP passes its arguments directly to `$client->messages->create(...)`, and Ruby does this:

```ruby
message = client.messages.create(
  model: Anthropic::Model::CLAUDE_OPUS_5_6,
  max_tokens: 1000,
  messages: [{role: "user", content: "Which bin takes a pizza box?"}]
)
```